A toy manufacturer runs a complaints agent and a recall-parts agent from one shared vault, each with dozens of open sessions. The supplier of its parts MCP server asks how many distinct tokens to expect.

Both agents use a workload authorization grant, a Claude Managed Agents beta (by request) in which an agent calls an MCP server as itself through a `wag` credential. Each agent gets its own access token for each credential, and all sessions of a single agent that use the credential share that token. Two agents on one credential therefore mean two separate tokens, however many sessions are open. Sharing a vault doesn't merge their identities.

Two cases add nothing to the count. An inline agent uses the token of the session's agent, and so does an outcome evaluation. Tokens are still renewed over time, near expiry or after a 401.